Claude Code configuration can cover every project on one machine or a single project, and the location of the directory decides which. For something you want in all your projects on the machine, use the home-directory copy: `~/.claude`, or `%USERPROFILE%\.claude` on Windows. For configuration that belongs to one codebase, use a `.claude/` directory in that project. Teams that use git share the project configuration by committing most of the files in that directory, though not all of them.